A product counsel named Devraj has three recurring headaches: slow mornings spent opening one tool after another, questions whose answers are buried in old internal material, and sudden trouble that leaves no time to dig. He wonders whether one tool covers all of them.

The `/brief` skill in the legal plugin of Anthropic's anthropics/knowledge-work-plugins repository is meant for these three situations. The first is starting the day with a scan of legal-relevant items across email, calendar and contracts. The second is researching a specific legal question across internal sources. The third is getting rapid context on a developing situation, such as a data breach, a litigation threat or a regulatory inquiry. Each situation has a matching mode: daily, topic and incident. The briefings are not legal advice and need review by qualified legal professionals.